No separate recalculation is needed when a financial model is populated from inside Excel, because Excel computes formulas natively. In that environment (Office Add-in / Office JS), a derived cell should receive a formula and never be set through `range.values`. An example is `range.formulas = [["=D14*(1+Assumptions!$B$5)"]]`, and tabs are reached with `context.workbook.worksheets.getItem(...)`. These are the instructions that Claude gets from 3-statement-model, a skill in Anthropic's anthropics/financial-services repository for completing Income Statement, Balance Sheet and Cash Flow templates.